Omar is puzzled: his launch script reports success every time, yet a colleague's session waits for a long while and then fails with `runner did not register within ETA after max attempts`. The script treats "already exists" as good news and stops there.

This pattern appears with on-demand runners in Claude Code self-hosted environments, a public beta on Team and Enterprise plans. The colleague's session was re-opened, meaning she messaged it after its runner had exited. Omar's `spawn-runner` hook, which the orchestrator runs to start a runner, found the old workload and exited 0 without creating anything. After 10 such requests in a row, the session changes from **Queued** to **Failed** in the **Activity** tab with that spawn error. Omar should check whether the hook names workloads by `CLAUDE_RUNNER_SESSION_ID` and switch to `CLAUDE_RUNNER_ORDER_ID`, which is new for each request.